While debugging a Claude Managed Agents session create that failed with `async_tools_unsupported`, you can rule out one model as the target of the support check. The API looks at the agent's model and at the models of the predefined agents the agent lists, but it skips this one. Its thread is also left uncovered by the session's `async_tools` setting, which lets covered threads continue while tool calls run. The participant excluded in both ways is the advisor.